Recent court decisions, regulatory changes, and legal news are what a legal research tool needs to reach, while an AI agent in financial services may analyze real-time stock prices, market trends, and regulatory updates. Both kinds of work benefit from real-time data and specialized knowledge. Anthropic named these two among the use cases for the Anthropic API's web search tool in its May 7, 2025 announcement.